**Our admin says Design and Slides are on now. So how do I actually start a presentation in Claude Desktop on 3P?**

Go to the home screen and type `/slides` in the message box, followed by what you want to make. For a design, such as a wireframe, type `/design` instead. For example:

```
/slides a quarterly update for the support team
/design a wireframe for a booking page
```

In Claude Desktop on third-party (3P), Design and Slides work in Unified Claude, which is on by default. The two features themselves are off until an administrator turns them on, and they require Claude Desktop 4.16336.0 or later.